Not every billed output token in a Claude API response is either thinking or the answer. One more kind of content raises `usage.output_tokens` by its entire length while leaving `usage.output_tokens_details.thinking_tokens` unchanged. A developer who monitors only the thinking figure would not see this cost, and would need the output total to capture it. That content is progress updates.